A backend engineer at a travel booking company wanted to know whether Anthropic offered any way to get timing data about her Claude calls into the monitoring tools her team already ran. She had been piecing together logs by hand whenever a booking assistant felt slow.

On October 14, 2026, Anthropic announced OpenTelemetry export, in beta, for API accounts. The feature sends spans for Messages API requests and for Claude Managed Agents sessions to a customer's own tools. A span is a record of one piece of work inside a trace. For her team, that covers both the direct Messages API calls and any Managed Agents sessions they run. The spans can come from the Claude SDK in her application or from an OpenTelemetry destination that she adds in the Claude Console. Because the feature is in beta, she treated it as such when planning the rollout.